**Liner notes researched at full strength**

A record label's reissue team uses the Claude API to compile artist histories. The developer chose the `high` thinking level at launch to be safe, and the cost per history now looks steep.

This is knowledge work, where lowering the effort parameter (`output_config.effort`, on models that expose it) tends to cost little. In Anthropic's runs on research and knowledge tasks, `medium` matched the accuracy of `high` for noticeably less, and `high` bought nothing measurable over `medium`. Going down to `low` took a third to a half off cost per task and gave up a few points of accuracy.

These figures are directional and change with each model release. The developer should run the same sample at all three levels, each in a separate session, include a known hard artist history, and use only levels the model accepts with the code's `thinking` setting.